**Do the Claude Enterprise MCP tunnel fixes work on our older tunnel?**

*We set up an MCP tunnel early on, and I assume the current troubleshooting steps cover every tunnel. True?*

Not every one. First determine whether yours is a research preview tunnel. Its page in claude.ai gives it away through any one of three signs: a **Beta** badge, a **Beta token**, or no **Connect tokens** section.

For a research preview tunnel, the Claude Enterprise MCP tunnel troubleshooting instructions hold only if you run release 3.0.0 or later. If your release is older than 3.0.0, follow the procedure for upgrading from research preview, or get in touch with your Anthropic account team.